Oluwaseun is writing a scheduled job to remove stale vaults for a team on Claude Platform on AWS. The job's environment holds AWS credentials only, and he has been asking around for an Anthropic API key to put in an `Authorization` header.

For Delete a Vault, a beta endpoint, Anthropic's curl example for Claude Platform on AWS uses no such key. It authenticates with AWS SigV4 request signing, through three lines: `--aws-sigv4` names the region and the `aws-external-anthropic` service, `--user` passes the access key ID and secret access key, and `x-amz-security-token` carries the session token.

```bash
curl https://aws-external-anthropic.$AWS_REGION.api.aws/v1/vaults/$VAULT_ID \
    -X DELETE \
    -H 'anthropic-version: 2026-10-21' \
    -H 'anthropic-beta: managed-agents-2026-04-01' \
    --aws-sigv4 "aws:amz:$AWS_REGION:aws-external-anthropic" \
    --user "$AWS_ACCESS_KEY_ID:$AWS_SECRET_ACCESS_KEY" \
    -H "x-amz-security-token: $AWS_SESSION_TOKEN" \
    -H "anthropic-workspace-id: $ANTHROPIC_AWS_WORKSPACE_ID"
```

Oluwaseun maps the job's existing AWS values onto those variables and adds the team's workspace ID for the final header.